**Code review: beta value in a Python request to a tunneled MCP server**

*Context.* The change calls a private Model Context Protocol (MCP) server through an MCP tunnel on Claude Platform, a research preview feature, using the Messages API and the Python SDK.

```python
client = anthropic.Anthropic()

response = client.beta.messages.create(
    model="claude-opus-5-6",
    max_tokens=1000,
    messages=[{"role": "user", "content": "Use the hello tool to greet tunnel."}],
    mcp_servers=[
        {
            "type": "url",
            "url": "https://echo.YOUR_TUNNEL_DOMAIN_HERE/mcp",
            "name": "echo",
        }
    ],
    tools=[{"type": "mcp_toolset", "mcp_server_name": "echo"}],
    betas=["mcp-tunnels-2026-06-22"],
)
```

**Blocking: wrong beta.** `mcp-tunnels-2026-06-22` belongs to the Tunnels API, which has its own separate beta. A Messages API request that uses a tunnel needs one of three MCP client headers: `mcp-client-2025-11-20`, `mcp-client-2026-09-15` or `mcp-client-2026-11-21`. They are alternatives, so one is enough. Suggested fix:

```python
betas=["mcp-client-2025-11-20"],
```

**Approved: request shape.** The `mcp_servers` entry and the `mcp_toolset` tool follow the MCP connector format. The MCP connector is the right feature here, since it is what the Messages API uses to call tunneled servers.

**Answer to the author's question about Managed Agents.** The team also uses this tunnel from Claude Managed Agents and asked whether the same header rule is listed there. Among the required beta headers for MCP tunnels, the `mcp-client-*` values are tied to the Messages API alone. For Managed Agents, the tunnel is selected in the Claude Console under **MCP servers**, with a **Subdomain** and a **Path**.

**Correction to the pull request description.** It describes the tunnel as covered by zero data retention and HIPAA. MCP tunnels are eligible for neither, and that data handling status names `/v1/tunnels` as its applicable endpoint. Please remove the claim.